**Choosing a Skill by document type**

For an Excel workbook with formulas and charts, the built-in Claude Skill to pick is `xlsx`. A PowerPoint presentation calls for `pptx`, a PDF document for `pdf`, and a Word document for `docx`. Two routes to using Skills appear in the CLAUDE.md of the Skills cookbook in anthropics/claude-cookbooks: reference the `skill_id` of a pre-built Agent Skill, or build a custom one and upload it with the Skills API. That file lists these four as the built-in Skills.